To get an answer after `claude-haiku-5-5` declines a request, an application can send that same request to `claude-sonnet-5-5`. Generalized, the idea is a sequence: the code detects the refusal itself by looking for `stop_reason: "refusal"` on the Claude API response, moves to the next model in its list, and stops at the first model that does not decline. This ordered loop over models is the client-side refusal retry.